An engineer at a podcast transcription startup wants a weekly list of the times Anthropic staff viewed the company's Claude content. Her current script downloads all audit activity and discards most of it locally.

With Access Transparency enabled, each human view of covered content by an Anthropic employee arrives as an activity of type `anthropic_access` on the Compliance API Activity Feed. The `activity_types[]` query parameter filters the feed to that type, which replaces her local filtering. This curl request asks for those events with a `limit` of 50:

```bash
curl --fail-with-body -sS -G \
  "https://api.anthropic.com/v1/compliance/activities" \
  --data-urlencode "activity_types[]=anthropic_access" \
  --data-urlencode "limit=50" \
  -H "x-api-key: $ANTHROPIC_COMPLIANCE_ACCESS_KEY" \
  -H "anthropic-version: 2026-10-21"
```

The `x-api-key` header carries her Compliance Access Key, and the Compliance API must be on. The endpoint is the existing Activity Feed endpoint, so she needs no new one.